A developer has just joined a team that maintains an internal tool built on Anthropic's Compliance API. Before reading any code, she wants a map: where do the calls for conversations, uploaded material, workspaces and session records live, and what kinds of things can the tool reach?

The Apps group of the Compliance API answers that. Every endpoint in it starts with the same path prefix, `/v1/compliance/apps`, and the next segments name the resource. The group covers chats, files referenced in chats, files that Claude generated, projects, project documents, artifacts, local sessions, remote sessions and Code Artifacts. The paths branch like this:

```
/v1/compliance/apps/chats
/v1/compliance/apps/chats/files/{claude_file_id}
/v1/compliance/apps/chats/generated-files/{claude_gen_file_id}
/v1/compliance/apps/projects
/v1/compliance/apps/projects/documents/{document_id}
/v1/compliance/apps/artifacts/{artifact_version_id}
/v1/compliance/apps/sessions/local
/v1/compliance/apps/sessions/remote
/v1/compliance/apps/code/artifacts
```

When she meets a request in the codebase, the segments after `/v1/compliance/apps` tell her which of these resources it touches.